Several managers at a retail chain sign in to the seller dashboard with one shared login. An engineer building its assistant notices that things one manager said would resurface for another.

Anthropic's commerce agents guide (Ali Shazal and Matthew Koen, September 2, 2026) addresses this for merchant-facing agents, the ones that answer sales questions and manage promotions, inventory and pricing for the business. It advises keying long-term memory, the facts kept across sessions, by person rather than by account, because merchant logins are often shared between operators.

Two requirements follow for the engineer. Each operator needs their own profile, and memory reads have to respect that operator's permissions. The guide's example is that a store manager's agent should not recall a fact a district manager stated.